**Q: We keep old supplier write-ups and our purchasing rules in a knowledge base. Would hooking it up change what the Operations plugin's `/vendor-review` skill does?**

It would add two things. If a knowledge base connector is connected, the `/vendor-review` skill in Anthropic's anthropics/knowledge-work-plugins repository searches for existing vendor evaluations, contracts and performance reviews. It also pulls procurement policies and approval thresholds. The skill refers to this kind of connector with the placeholder `~~knowledge base` and points to CONNECTORS.md for unfamiliar placeholders or for checking which tools are connected.

These lookups depend on the connector being in place. The Operations plugin's commands also work standalone, in which case you provide the context and details yourself.